While `has_more` is `true`, a `before_id` read of the Compliance API Activity Feed is not caught up. Each page is adjacent to the cursor you pass, and the loop walks toward the present one page at a time. The pages still outstanding are the newer ones, between this response's `first_id` and now, and they stay unread until you finish the loop or run again. Persist the cursor only after `has_more` is `false`.